**How do I let my Managed Agent use every built-in tool freely except bash?**

In Claude Managed Agents (beta), set a permissive default on the agent toolset and add an exception in its `configs` array (`Configs` in the C# and Go SDKs). A permission policy decides when a tool call may run, and a `configs` entry overrides the toolset's default policy for one named tool. In Python:

```python
tools = [
    {
        "type": "agent_toolset_20260401",
        "default_config": {"permission_policy": {"type": "always_allow"}},
        "configs": [
            {"name": "bash", "permission_policy": {"type": "always_ask"}},
        ],
    },
]
```

Pass this list as the `tools` configuration when you create the agent. Bash commands then wait for your confirmation, while the remaining tools in the toolset run without a check.